Aiko has built websites for years, but her manager now wants something that runs inside Zoom, and she doesn't know what to learn first.

For newcomers to Zoom Apps, the zoom-apps-sdk skill in the partner-built Zoom plugin (anthropics/knowledge-work-plugins) sets out a quick start path in this order:

1. Run preflight checks from RUNBOOK.md.
2. Read the architecture, to understand how Zoom loads and communicates with the app.
3. Build a first Express + SDK Hello World app, with ngrok for local development.
4. Understand running contexts, meaning where the app runs, such as inMeeting, inMainClient and inWebinar.
5. Implement In-Client OAuth with PKCE, including token exchange and storage.
6. Add features from the 100+ SDK methods.
7. Troubleshoot with the quick diagnostics for common problems.

Aiko begins with the runbook before writing any code.